**When I resume a stopped reply on a Ruby SDK message thread, how do I override what the original call used? I reassigned `runner.params` and nothing changed.**

On a message thread (beta) in the Anthropic Ruby SDK, a resume reuses the stopped call's params and `extra_headers`. Replace each param separately, and `extra_headers` as a whole. Either pass the value to the call that resumes, or set it with `thread.update`. If a tool runner does the resuming, call `thread.update` before `thread.tool_runner`.

Giving `runner.params` the value it already has doesn't count as a replacement, which may explain what you saw.

A resume doesn't reuse `fallback_credit_token` or other `request_options`. Be aware too that the API can reject a resume that changes request fields, including which user profile, workspace and MCP servers it uses.